"Just tell me which ones to approve," writes the Entra administrator to a program director who wants Claude to read staff mail, calendars and documents without changing anything.

The Microsoft 365 connector for Claude Desktop has a starting set that fits. When the **Microsoft 365** card on the Claude for Government Config page is first opened, eight permissions marked **Default** are already selected under **Access**:

- `Mail.Read`
- `Mail.Read.Shared`
- `Calendars.Read`
- `Calendars.Read.Shared`
- `Files.Read.All`
- `Sites.Read.All`
- `Chat.Read`
- `OnlineMeetings.Read`

Together they give read-only access to the member's mail, calendar, files, sites, Teams chat and online meetings. The director sends this list, and the Entra administrator adds and approves each as a Microsoft Graph delegated permission, along with `User.Read` and `offline_access`, which the connector always requests at sign-in.